# How to Buy Claude API Credits and Keep the Balance Topped Up

These steps apply to Claude Console organizations that pay for the Claude API with prepaid usage credits.

## Make a purchase

1. Log in to the Claude Console as a user with an Admin or Billing role.
2. Open the Billing page at platform.claude.com/spending/billing.
3. Click "Buy credits."
4. Enter the amount you want and confirm.

There is no waiting period, because the credits are available immediately. The same Billing page displays your organization's available credit balance and its credit usage, so you can check the result there.

## Turn on auto-reload

Auto-reload is a Console setting that buys more credits for you whenever the balance drops below a threshold you choose.

1. On the Billing page, find the Credit balance section.
2. Click "Set up auto-reload." If the feature is already on, this button is labeled "Manage auto-reload."
3. In "When credit balance reaches," type the balance that should trigger a purchase.
4. In "Bring credit balance back up to," type the balance to reload to.
5. Click "Turn on," or "Update" if you are editing existing settings.

## Read the button before you click it

The final button changes when your balance is already at or below the minimum you entered. It then reads "Turn on and purchase" or "Update and purchase," and clicking it charges you right away for enough credits to reach the target, plus applicable taxes. For example, with a balance of $15, a trigger of $20 and a target of $100, you would pay for $85 of credits plus taxes at that moment.